A product operations specialist charts how many artifacts colleagues produce in Claude Code and Cowork. Her graph sits flat at zero through mid-August 2026 and then jumps, which her manager reads as a sudden surge in adoption.

The jump reflects when counting began. In `GET /v1/organizations/analytics/users` (Claude Enterprise plan, API key with the `read:analytics` scope), both `claude_code_metrics.core_metrics.artifacts_created_count` and `cowork_metrics.artifacts_created_count` are counted from 2026-08-17 and report 0 for any earlier day. She should start the chart on that date.

From then on, each artifact counts once, on the day a session first saves it, so later saves do not add to the total. Because a creation belongs to a single day, a range requested with `starting_date` gives an exact count for both fields.